# Worked example: moving a Claude Desktop on 3P configuration to a Linux machine

An administrator has exported a **JSON config** file from Claude Desktop on third-party (3P) and wants a Linux workstation to use it.

**First attempt.** She copies the file into the Linux local location, `~/.config/Claude-3p/configLibrary/`, and restarts the app. Nothing changes, because the app doesn't read an exported JSON config file from that directory.

**What the directory holds.** The in-app configuration window writes `configLibrary`, which has this layout:

```text
~/.config/Claude-3p/configLibrary/
  _meta.json    records which saved configuration is applied
  <id>.json     one file for each configuration
```

Where the app can use the device's secure storage, the API keys inside these files are encrypted for the OS user account that saved them.

**The working approach.** She opens **Developer → Configure Third-Party Inference…**, selects **Import configuration…**, and loads the exported file there.

**Making it managed.** To control the workstation centrally, she uses the Linux managed location, `/etc/claude-desktop/managed-settings.json`. That file takes JSON values, as a bootstrap response does (a bootstrap response is configuration that the app fetches from a server the device points to).

**Other targets use other formats.** A macOS profile and the Windows registry take values written as strings, so an array that is plain JSON in the Linux file becomes JSON encoded as a string there. If the organization used the Enterprise Admin Console instead of device configuration, she would fill in fields on the console's pages, import a file, or send JSON in an Admin API request.